**Events, methods and control calls compared in Zoom Virtual Agent on the web**

The virtual-agent skill of the Zoom plugin for Claude gives three overlapping lists of names for Zoom Virtual Agent web integrations: events, methods and control calls. Control calls are the ones made in the fourth step of the skill's web lifecycle, which takes place after event listeners have been registered.

| List | Count | Names |
|---|---|---|
| Events | 6 | `open`, `close`, `show`, `hide`, `engagement_started`, `engagement_ended` |
| Methods | 8 | `close()`, `endChat()`, `hide()`, `show()`, `ChangeCampaign(id, channel?)`, `updateUserContext()`, `waitForInit()`, `waitForReady()` |
| Control calls | 5 | `open`, `close`, `show`, `hide`, `endChat` |

Three names occur in all three lists: `close`, `show` and `hide`. Each is an event, a method and a control call.

The name `open` is treated differently. The skill lists it as an event and as a control call, but its eight methods do not include an `open()` entry. For `endChat` the gap falls elsewhere: it is a control call and the method `endChat()`, but no listed event has that name.

Some names belong to one list alone. The two engagement events, `engagement_started` and `engagement_ended`, appear only among the events. Four methods appear neither among the events nor among the five control calls: `ChangeCampaign(id, channel?)`, `updateUserContext()`, `waitForInit()` and `waitForReady()`.